A Claude Code self-hosted runner that quits at startup with an error naming a directory, before it registers, couldn't create or write to its base directory, the place where it keeps repository checkouts and per-session directories. Check whether the command included `--base-dir`. If the flag was left out, the runner fell back to a fixed path that succeeds under just two conditions: the directory is already there and writable, or the runner was launched as root. That fallback path is `/workspace`. The runner serves self-hosted environments, which Team and Enterprise plans have in public beta.